Two weeks after a company-wide launch of Claude Code, Lucía, the identity administrator, finds a reminder to undo the temporary increase in allowed sign-in attempts. She isn't sure whether reverting it will lock people out.

For the Claude apps gateway, the answer depends on whether the identity provider (IdP) issues refresh tokens. The two limits in question are `rate_limits.device_authorization` for sign-in starts and `rate_limits.device_verify` for code submissions, both counted per client IP address.

When the IdP issues refresh tokens, Claude Code renews gateway sessions silently, so Lucía can lower both limits again now that the rollout is over. Without refresh tokens, developers sign in again every `session.ttl_hours`. In that case she leaves both limits raised and sizes them to also cover those repeat sign-ins.